A Tres Finance user reviews proposed ERP rules as a table that gives each rule a number, a rule name, its conditions and its accounts. A row might be named ETH Inventory, with the condition `asset_class=Ether` and an `inventory_account` assignment. No such table appears until the accounting architecture is agreed, and the final version is revised with the user until approval is given. These stages are Step 5, "Design Rules", and Step 6 of the `tres-erp-rule-suggestions` skill that the TRES Finance plugin provides for Claude Code.